Approval for straying from the documented process, in a Claude Code Migration Kit run, depends on a written record: an unlogged deviation counts as one that nobody approved. The human writes each record at a gate, or signs off on it there. For a pattern to follow, the kit cites the review pass that Run 1 skipped. These terms govern the deviation log in the kit's rulebook template, `templates/RULEBOOK.md`.